**Strict tool use, and a refusal came straight back**

*Our agent uses strict tool use on the Claude Messages API. I added server-side fallback, yet one call returned `stop_reason` `refusal` without moving on to the next model. Bug?*

Not necessarily, because this is a known limit of the beta. Server-side fallback normally reruns a refused request on another model, but a request that uses strict tool use can end in a refusal with no further fallback attempt. Requests that use structured outputs are subject to the same limit. For your agent, this means `fallbacks` doesn't remove the need to check for a refusal: test `stop_reason` before your code expects a tool call or schema-shaped output, and keep a path for the case where it equals `refusal`.